# Troubleshooting: Claude API activity that you don't recognize

**Symptom.** You notice Claude API activity that neither you nor your team can account for, and you suspect that one of your API keys (the secret values that code uses to call the API) is in someone else's hands.

**First response.** Revoke the key right away. Immediate revocation is what Anthropic recommends whenever a Claude API key may be compromised, so the deletion comes ahead of any longer investigation into how the key got out.

**Where the control is.** Sign in to your Claude Console account and open the API keys page at platform.claude.com/settings/keys. Next to the key in question is a menu shown as three horizontal dots. Click it, then pick "Delete API key."

**"I was looking for a revoke option."** The option to select is the one labeled "Delete API key." Deleting the key through that menu is how you revoke it.

**"I deleted the key, and the suspicious activity continues."** Contact Anthropic's Support team. Ongoing suspicious API activity after a revocation is a case that Anthropic directs to Support.

**"The activity stopped, but something still worries me."** The Support team is the contact for this case too. Anthropic invites you to reach out with other concerns as well, so continuing suspicious activity is not a requirement for getting in touch.